**Changing how long a Zoom RTMS bot waits before reconnecting**

To avoid a thundering herd, meaning many clients retrying at the same moment, the Zoom plugin's RTMS (Real-Time Media Streams) example adds up to 1000 ms of random time to the exponential delay; this is jittered backoff. To keep waits from passing 30 seconds, it wraps the exponential delay in `Math.min(..., 30000)`, giving capped exponential backoff. For growth in equal steps it uses `config.reconnect_base_delay_ms * reconnectionAttempt`, which is linear backoff. All three options appear in Anthropic's knowledge-work-plugins repository.

```javascript
const baseDelay = config.reconnect_base_delay_ms * Math.pow(2, reconnectionAttempt - 1);
const jitter = Math.random() * 1000;  // Random 0-1000ms
const delay = baseDelay + jitter;
```